The asylum one-year filing rule is one of the rows in the federal table of `legal-clinic/references/plausibility-bands/IL.md`, the Illinois plausibility-bands file in Anthropic's Claude for Law School Clinics plugin. The row gives a typical range of about one year from the most recent entry, cites 8 USC § 1158(a)(2)(B), and notes that exceptions exist. Like the file's other ranges, it is a plausibility window rather than a holding.